Mid-conversation tool changes, in beta for Claude Fable 5.2, let you add or remove tools in a `role: "system"` message and leave `tools` unedited. Send the `inline-tools-2026-09-15` beta header on the Claude API, Claude Platform on AWS, Claude Models on Google Cloud (Anthropic managed), and Microsoft Foundry. A second header, `mid-conversation-tool-changes-2026-07-01`, works for changes that name a tool by reference, on the platforms that support it.